**I want to add a validator to the Anthropic Terraform provider that rejects a value the API already refuses. Someone's `terraform plan` check in CI would start failing, so I assume review blocks it?**

Not necessarily. REVIEW.md in anthropics/terraform-provider-anthropic allows a new plan-time error, whether from a validator, `ValidateConfig` or `ModifyPlan`, when every plan it rejects is one whose apply already fails on the base branch (the branch treated as released). Nobody had that configuration working, and users simply learn of the problem earlier. You are right that there is a cost: a `terraform plan` gate that used to pass now fails, and the error holds up the rest of the workspace until the configuration is fixed. REVIEW.md accepts that cost because the apply behind it never succeeded. Your pull request still has to show that the case's conditions hold.